Getting a workspace's data encrypted under your own key takes two stages. You begin in AWS KMS, Google Cloud KMS or Azure Key Vault by creating the customer-managed key (CMEK) and registering it with Anthropic. You finish in the Claude Console, once per workspace: open https://platform.claude.com/data-controls/retention, which is the Data retention page, and choose the workspace at the top. Then save your key as the selection under **Encryption key**.